**Reading browser log entries, errors and warnings**

Console messages from a browser tab can be retrieved through the Claude beta Messages API, with each log entry, error or warning on its own line. What comes back is the output gathered since the driver attached to the tab and since the previous read. Getting nothing back is therefore not evidence of no traffic when the tab predates the attach. The `browser` toolset tool that returns this output is `read_console`.

```json
{
  "type": "tool_use",
  "id": "example-id-2",
  "input": {},
  "name": "read_console",
  "toolset_name": "browser"
}
```